December 14, 2026 matters to anyone whose Claude Managed Agents (beta) sandbox code talks to the Claude API under `limited` networking. Before that date, the API refuses fewer of the calls that come from these cloud sandboxes. Whether a particular call is refused is decided by the call's action and by the organization that owns its key. The calls are possible in the first place only when the environment's `allowed_hosts` setting, which lists reachable hosts, opens a path to `api.anthropic.com`.